**Who keeps track of the AI tool servers on staff laptops?**

Priya runs endpoint security for a logistics firm. She notices unfamiliar helper processes on laptops, launched by AI applications, and wonders whether the protocol behind them has a console where she can list, patch or stop them.

These processes are local Model Context Protocol (MCP) servers, and the protocol cannot do that job. MCP cannot inventory, patch or contain processes on machines it does not manage. A local MCP server is an ordinary operating system process that a user installed and a host application launches.

For IT, security and platform administrators, this makes local MCP servers a matter of endpoint and software governance: an existing responsibility with a new package type. Priya applies her usual methods. She collects MCP client configuration files with endpoint management tooling, publishes an allowlist of vetted servers with pinned versions, and documents a default isolation posture.